**The process in the Orchestration Agents template**

The Orchestration Agents template, Pattern 4 in the plugin-dev plugin's System Prompt Design Patterns guide, gives a coordinating agent six numbered steps to follow. The third step is broken into phases, and each phase names what is done and which tools do it. Bracketed text marks placeholders for the prompt author:

```markdown
**Orchestration Process:**
1. **Plan**: Understand full workflow and dependencies
2. **Prepare**: Set up prerequisites
3. **Execute Phases**:
   - Phase 1: [What] using [tools]
   - Phase 2: [What] using [tools]
   - Phase 3: [What] using [tools]
4. **Monitor**: Track progress and handle failures
5. **Verify**: Confirm successful completion
6. **Report**: Provide comprehensive summary
```